**In the month-end-closer plugin's roll-forward skill, I assume the opening and closing balances both have to come from a close package. Is that right?**

No. The roll-forward skill in the month-end-closer plugin of Anthropic's anthropics/financial-services repository treats the two ends of the schedule differently. For the beginning balance it accepts either of two references: the prior-period close package, or the general ledger (GL) balance at the prior-period end date. For the ending balance it names one reference, the GL balance at the period-end date. A close package therefore appears only as one option for supporting the opening figure, and the closing figure is tied to the ledger itself.